For a podcast tool that writes show notes with the Claude API, the plan was a one-line change: replace the old model string with a newer Claude model and collect the savings. An upgrade made for cost reasons is still a migration, and it has three parts beyond that line.

First, handle the new model's breaking changes. Second, audit the prompt surface again, which covers prompts, skills and tool descriptions. Third, repeat the effort sweep, meaning a run of the same tasks at several effort levels, and begin from the new model's default rather than the level tuned for the old model.

The sweep matters for the bill, since in Anthropic's published runs the cheapest upgrade was often the new model at a lower effort setting. A saving is not guaranteed, so the show-notes workload has to be measured before the upgrade counts as cheaper.